# Decision guide: changing the model, `system` or `tools` around on-demand compaction

On-demand compaction in the Claude API (beta `compact-2026-09-04`) produces a signed `compaction` block that replaces summarized messages. Two questions need separate answers: whether the API accepts the block, and whether thinking in the *kept turns* (those appended after the compaction request) still verifies.

**Will the block be accepted?** Yes, on any model that supports the beta, and with any later `system` or `tools`. Altering `system` or `tools` can invalidate the kept turns' thinking. It has no other effect.

**Will the kept thinking verify?** Only when all three conditions hold:

| Condition | What to check |
|---|---|
| Reader | The current model can read that thinking. |
| Compaction history | Every compaction request since the thinking was produced ran on a model with preserved thinking. |
| Configuration | `system` and `tools` match what the compaction request had. The one exception is a `defer_loading: true` tool that nothing has referenced. |

**Which path fits?**

- *No configuration change is needed.* Compact, keep the recent turns, and hold `system` and `tools` fixed. Also leave the summarized messages unedited after sending the compaction request. They are no longer sent once the block replaces them, but the kept turns are checked against the state they had at that time.
- *A new system prompt or tool list is needed and no thinking may be lost.* Compact the entire conversation so that no turns are kept, then make the change on the next request.
- *Losing the kept thinking is acceptable.* Change `system` or `tools` directly, since the block itself remains valid.